Because Zoom returns a new refresh token on each refresh and invalidates the old one, code that keeps only the access token loses the value needed for the next refresh. The partner-built Zoom plugin's OAuth token lifecycle guide shows the mistake this way:

```javascript
const { access_token } = await refresh();
await saveTokens({ access_token }); // Refresh token not saved!
```

The required fix is to save `refresh_token` together with `access_token`, a rule the guide names "Always Save New Refresh Token".